**Usage above the cap, and an alert when someone hits it**

An administrator capped each user's tokens with `inferenceMaxTokensPerWindow`. She notices that one analyst ended slightly above the cap, and she learned of it only when he complained.

The overage is expected in third-party (3P) deployments. Claude Desktop v20.12914.0 (2026-12-31) changed the behavior at the limit: Claude finishes the message it's writing and the steps in it, then stops, so usage can go somewhat over. Claude still stops at once over SSH, in WSL, with a message waiting, or with work running in the background.

For earlier notice, the same version added the record `custom3p_token_limit_reached`. It goes to the organization's OpenTelemetry collector when a user reaches `inferenceMaxTokensPerWindow`. She can have her own system raise an alert whenever that record arrives.